**I assume the gateway address I give the Claude Security GitHub Action should be a host name whose DNS we manage ourselves. Is that right, and why would it matter?**

Yes, that is Anthropic's instruction for a model gateway used with `anthropics/claude-plugins-official/plugins/claude-security`: use a host name whose DNS your organization controls. The reason is the action's relay, which reaches each IPv4 address that the name resolves to, including private ones. Whoever controls the DNS records therefore decides which addresses the relay connects to.

That host name goes in the `model_base_url` input. The gateway's key, supplied in `model_auth_token`, is sent only as a bearer token.